"Where do I rerun the installer step?" asks a new hire at a seed distributor. She has fixed a mistyped hostname in the manifests that link Claude to the greenhouse order system, and the team deploys those manifests with `kubectl apply`.

There is nothing to rerun. The install is a Claude Enterprise MCP tunnel, and one made with `kubectl apply` (including Kustomize) always uses its own server certificate rather than one that the setup component issues. With your own server certificate, setup doesn't run when a corrected domain or ID is deployed. She checks the certificate against the correct domain, renews it if a check fails, applies the change in the cluster, and tests with a tool call. Where `kubectl apply` has no instructions of its own, the Helm instructions apply. A research preview tunnel needs release 3.0.0 or later for these steps.